**How to start using the Beckett plugin with Claude**

Beckett is a plugin listed in the Claude marketplace, at claude.com/marketplace/plugins/beckett. It keeps personal information of several kinds, and its listing says that Claude can find and update any of that information. Getting started takes two steps.

1. Go to the Beckett plugin's Connectors tab and select Connect.
2. Sign in, or create an account if you do not have one.

**What Beckett holds**

The listing opens with "Notes that organize themselves" and then names the other things that Beckett keeps:

- tasks and reminders
- a calendar
- grocery lists
- recipes and meal plans
- watchlists
- birthdays
- habits

**What Claude can do with it**

The listing describes Claude's access in one sentence: "Claude can find and update any of it." That sentence names two actions. Finding means looking up something already stored in Beckett, such as a birthday or a recipe. Updating means changing what is stored, such as a grocery list or a reminder. The words "any of it" extend both actions across the whole list, from notes and the calendar to watchlists and habits.